Teaching Claude a team's way of doing something, such as variance analysis, calls for a workflow encoded in a markdown file, which starts either from a slash command or automatically once Claude sees that it is relevant. That file is a skill. Work that should run from start to finish unwatched, like tracking regulatory filings across jurisdictions and flagging the material ones, goes to a subagent. Both are bundled, along with connectors, in a Claude Cowork plugin.